Working through a Zoom token or scope error begins with understanding which OAuth grant type the app uses and why, which is the job of the zoom-oauth skill. Linking the failing endpoint to the scopes and app type it requires comes next, through zoom-rest-api. Checking that webhook requests are validated correctly is an optional last step handled by zoom-webhooks. This ordering is laid out in the Token and Scope Troubleshooting guide of the partner-built Zoom plugin for Claude, found in Anthropic's knowledge-work-plugins repository.